**Claude Tag memory retention**

Claude Tag memory is retained rather than discarded after each task. Claude remembers context in order to do its work, so both channel memory and workspace memory persist. Memory and activity respect channel boundaries, and admins can review or delete what Claude remembers. Claude Tag is the way to work with Claude in Slack by tagging @Claude, and it is in beta on Team and Enterprise plans.